After moving a podcast transcript tagger onto a single virtual machine, a solo developer went looking for the resource fields he had seen in a colleague's Kubernetes setup. His copy of self-hosted Claude Managed Agents runs on Docker Compose, and his agent regularly starts well over a hundred helpers to tag a back catalog.

The helpers are workflow agents from dynamic workflows, a beta feature where an agent writes a script that launches many agents and gathers their output. A server runs up to 128 of them at a time under the default `scheduler.max_concurrent_turns`, alongside 128 other turns. The fields he remembered, `requests.cpu` and `limits.memory` under `server.resources`, belong to the Kubernetes server values file. On Docker Compose the step is to size the host machine. Since his runs often approach 128, each server needs 4 vCPUs and 8 GiB of memory, plus 1 GiB if he uses the Files API.